**Q: Am I right that the initiating-coverage skill wants Bull/Base/Bear scenarios in the model and a firm recommendation before it will start the final report?**

Yes, both are on the checklist that precedes Task 5 (Report Assembly). The initiating-coverage skill in Anthropic's anthropics/financial-services repository verifies that the Task 2 financial model exists and can be opened, has 5 years of projections, and contains Bull/Base/Bear scenarios. For the Task 3 valuation analysis, it checks that a price target has been determined, that a BUY/HOLD/SELL recommendation is set, and that the DCF (discounted cash flow analysis) and comps (comparable companies analysis) are complete. Should any of these checks fail, the skill says to stop and finish the missing task first.